**Checking that a local Claude in Office bootstrap server responds**

Once Anthropic's Python bootstrap reference server for Claude in Office is running on your machine, you can confirm what it returns by calling it with curl. The request passes the locally minted token as a bearer credential and includes the `X-Claude-User-Agent` header that the add-in itself sends; the README's example value is `claude-word/1.0.0`. The call goes to port 8080 on `127.0.0.1`, at the `/bootstrap` path.

```bash
curl -H "Authorization: Bearer $TOKEN" \
     -H "X-Claude-User-Agent: claude-word/1.0.0" \
     http://127.0.0.1:8080/bootstrap
```